The merchant agent in Claude for commerce, an open-source blueprint for commerce agents on Claude, supports the people running the store. It has its own backend interface for reaching your analytics, catalog, inventory, pricing, and campaign systems. Five skills cover its work: performance insights, inventory and operations, catalog and listings, pricing and promotions, and marketing campaigns.